**Should the lock file go in Git, or in `.gitignore`?**

*Our template ignores generated files, and I lumped the Terraform lock file in with them. We use the Anthropic Terraform provider.*

Commit it. With the lock file in version control, you choose when to take a new release of the provider.

That control matters here for two reasons. The provider generally follows Semantic Versioning 2.0.0 conventions, but some backward-incompatible changes can ship in a minor version, so a minor bump isn't guaranteed to be compatible. The provider is also in beta, which means resource types and their arguments can change in ways that require updates to your configuration. Remove the lock file from your ignore list and treat each provider upgrade as a deliberate change.